**`delivery.secret` in `events/subscribe` (MCP Events)**

`delivery.secret` is the webhook signing secret in the MCP Events extension (SEP-3415, created 2026-10-05). It is REQUIRED, the client supplies it, and the server never generates one. Servers MUST reject a value that is not `whsec_` followed by base64 that decodes to 24 to 64 bytes. Client SDKs SHOULD generate it by default from a cryptographically secure pseudorandom number generator (CSPRNG). Because the secret originates with the party that verifies deliveries, the receiver can check the very first POST without further coordination after the subscribe.